**Environment variables field in a saved local environment**

**Environment variables** is part of a saved local environment's form in Claude Desktop's Code tab. Create or edit the environment, select the field and enter one pair per line:

```
KEY=value
```

Select **Done** if it appears, save with **Create environment** or **Save**, then start a new Claude Code session from that environment. No other sessions receive the variables. Where Desktop sets a variable itself, as with `API_TIMEOUT_MS` or `ANTHROPIC_BASE_URL`, its value can replace yours.